**Q: Can the Microsoft 365 connector in Claude for Government change our data, or only read it? And can I toggle its tools one by one?**

It is read-only unless an administrator opts in to more. Write permissions are selected under **Access** on the **Microsoft 365** card, and until someone selects them the connector only reads.

Per-tool control is limited. Apart from **Optional tools**, the **Microsoft 365** card has no per-tool setting. That differs from connectors an administrator adds, where each tool can be switched on or off under **Tool policy**. In Claude Desktop 20.3155.0 or later, some read-only tools, such as those of the Microsoft 365 connector, also run without an approval prompt by default.